**Q: Finance plugin for Claude Cowork. What's it for?**

It streamlines finance and accounting workflows inside Claude Cowork. The range runs from journal entries and reconciliation to financial statements and variance analysis. Its purpose is to speed up audit prep, month-end close and the work of keeping your books clean. The plugin delivers this through skills, such as `/financial-statements` and `/variance-analysis`, which are among its eight close-week skills. If your admin manages plugins, the Finance plugin may not be available to you yet.